**Changing course while a session is running: two mechanisms on Claude Platform**

Long-running work rarely ends with the setup it began with. In May 2026, Claude Platform added one way to revise instructions and another to revise tools.

**Revising instructions on the Messages API.** Picture a support assistant whose refund policy changes at noon. Prompt caching depends on a prefix of the prompt that matches the previous turn. Mid-conversation system messages, launched May 28, 2026 for Claude Opus 4.8, let the new policy enter the `messages` array as a `role: "system"` entry following a user turn, and prompt cache hits were preserved. No beta header was involved, though placement rules applied. The order of roles looks like this:

```text
role: "user"       earlier question
role: "assistant"  earlier answer
role: "user"       new question
role: "system"     updated refund policy
```

Shorter conversations could benefit too, since Claude Opus 4.8 lowered the minimum cacheable prompt to 1,024 tokens, below the Claude Opus 4.7 minimum. With adaptive thinking enabled, Claude Opus 4.8 also reasoned only when a turn called for it, wasting fewer thinking tokens than Claude Opus 4.7 at equal effort.

**Confirming the cache held.** Cache diagnostics, in beta from May 13, 2026, compared a request with the turn before it. The caller sent `diagnostics.previous_message_id` along with the `cache-diagnosis-2026-04-07` beta header, and the API reported a `cache_miss_reason` describing where the prefix diverged.

**Revising tools in Claude Managed Agents.** An agent session has a different need. From May 19, 2026, a developer could update the agent's MCP server and tool configurations on a session that was still active.